A logistics company is issuing Android phones to its dispatchers, who will join morning briefings through a Zoom meeting embedded in the staff web app. The IT administrator must choose which handsets and which browser to approve.

Two version numbers matter, according to the browser support reference in the Zoom plugin, a partner-built Claude plugin in the anthropics/knowledge-work-plugins repository. Most Android browsers are Chromium-based, and Zoom Meeting SDK for Web features depend on the Android OS version and the Chrome version. Android 10+ is listed with full support, and Chrome 112+ enables 720p in landscape mode. The reference flags one exclusion as important: Firefox on Android is not supported, because it uses the GeckoView engine.

The administrator approves phones on Android 10 or later with Chrome 112 or later and leaves Firefox off the list.